**`ANTHROPIC_FEDERATION_RULE_ID` and `ANTHROPIC_ORGANIZATION_ID`**

`ANTHROPIC_FEDERATION_RULE_ID` and `ANTHROPIC_ORGANIZATION_ID` are the federation variables that let Claude Code authenticate through Workload Identity Federation (WIF). Both must be set for Claude Code to use them, and together they rank above a claude.ai login. For the identity token exchange, Claude Code also reads other WIF variables, such as `ANTHROPIC_IDENTITY_TOKEN_FILE`. They are checked after `ANTHROPIC_PROFILE` and before the active profile, and not at all in bare mode, Claude Desktop or cloud sessions.